Anthropic's competitive-brief skill, found in the product-management plugin, sorts market trends into signal and noise. It defines signals as trends backed by behavioral data, growing investment, regulatory action or customer demand. It defines noise as trends backed only by media hype, conference buzz, or competitor announcements that come without customer traction.